Tier 1 (Fully Supported) sets the strictest conformance and response targets among the Model Context Protocol (MCP) SDK tiers. A Tier 1 SDK needs a 100% pass rate on the conformance tests. It implements new protocol features before the new spec version is released, on a timeline agreed per release according to feature complexity. Issues are triaged, meaning labeled and judged valid or not, within 2 business days, and critical bugs (issues labeled `P0`) are resolved within 7 days.